A sales director at a packaging supplier is deciding whether to encourage her reps to let Claude retain details between chats. She asks a practical question: what kind of thing does it actually try to keep?

Memory in the Claude app, introduced on September 11, 2025, focuses on learning a user's professional context and work patterns, with the stated aim of maximizing productivity. Anthropic lists what that covers: a team's processes, client needs, project details and priorities. One of its three examples matches her case, since sales teams keep client context across deals. In the other two, product teams maintain specifications across sprints, and executives track initiatives without constantly rebuilding context. For her reps, the relevant categories are what each client needs and which priorities the team has set.